A paralegal asks an AI assistant a question about an old court ruling and gets a crisp, assured answer. Later she learns the details were invented, and what bothers her most is how certain the reply sounded.

Anthropic, the company that makes the Claude assistant, calls this kind of error a hallucination: the AI model makes something up. A hallucination is often worse than an ordinary mistake because the AI appears very confident, and it may even try to convince the user that it is right. Anthropic does a lot of work to keep Claude accurate, but AI models still sometimes invent things. For the paralegal, a confident tone is not evidence of accuracy. She can ask Claude how confident it is and whether anything might be wrong, and she should cross-reference critical points with trusted sources.